The auto-compaction thrashing error in Claude Code appears when one file or tool output is so large that the context window refills immediately after each summary. Auto-compaction normally condenses the conversation as context fills up. In this situation Claude Code stops auto-compacting after a few attempts and displays the error instead of looping.